**Q: Halfway through my Claude cost search I got better token measurements, and a cell I had ruled out now looks cheap. Is reopening it cheating?**

It's part of the procedure. In the model tier × effort walk, pruning is calibrated deferral, not deletion. A cell is set aside because its projected cost did not come in under c*, the cost of the incumbent that passed your quality floor. When the projections recalibrate, re-admit the deferred cell.

Projections can be far off: measured errors have run about 2× optimistic and 2.8× too high. In the second case, switching to a token profile matched to the candidate's effort showed the cell was cheaper than the incumbent.